**Storing Claude's generated output on local disk**

After Claude has generated a file, a Ruby application may want its own copy. Start by picking the destination yourself rather than reusing whatever name the file carries. Then fetch the file by its ID from the Claude Files API, read the result and write it out:

```ruby
path = "results/output.bin"
File.binwrite(path, client.files.download(file_id).read)
```

The fetch is handled by `client.files.download`, part of the Files API support that the Anthropic Ruby SDK provides without a beta header from version 1.64.0.